**Q: We run Limble. Am I right that Claude for Manufacturing needs nothing built for it, but we shouldn't count on it closing work orders?**

Right on both counts, according to the plugin's `custom-connector` skill. It says Limble publishes a hosted MCP, which is Tier 1 (vendor MCP), so there is nothing to build. Limble isn't one of the plugin's four supported connectors, so it is added for your plant. The connection gives assets, work orders and maintenance history in real time. Write scope for closing out work orders isn't confirmed publicly, so the skill says to plan on the `breakdown-diagnosis` skill drafting an update that the technician applies, rather than updating the ticket itself.